**Q: We're making a morning briefing bot, and readers will want to check where each claim came from. Does the Claude API have something for current events that shows its sources?**

Use web search / fetch, an Anthropic-provided server-side tool. Claude issues a search query or a URL, Anthropic executes it, and the results come back with citations.

The tool covers two needs. The first is information past Claude's training cutoff, such as news, current events and recent docs, which is the core of a briefing. The second is the content of a specific URL, useful when the bot has a particular page to read. Because the tool is server-side, you declare it in `tools` and run nothing yourself.